`$.settings.read` is how a person's mod reads settings in Claude Code under sec-default, the security mod for organizations. A person's mod is a plugin with a hooks module that the person installed. Reading is handled apart from the rest: any other settings event that a plugin raises passes sec-default only when a person caused it.